**`url_sources` on the Managed Agents `web_fetch` config**

`url_sources` belongs to the `web_fetch` tool config (`BetaManagedAgentsWebFetchToolConfig`) in the agent object that the Claude API's beta Create Agent endpoint returns (`POST /v1/agents`, header value `managed-agents-2026-04-01`). It states which sources contribute URLs that the tool may fetch. When it has a value, a response always gives it in object form, with the members `client_tool_results`, `server_tool_results` and `user_input`. When it was not set, it is null, and null allows every source.

```json
"url_sources": {
  "client_tool_results": null,
  "server_tool_results": null,
  "user_input": null
}
```